**Q: Techpool plugin for Claude: what's in it?**

Two components appear under "What's included" on the Techpool plugin's Claude marketplace page. The first is a connector named Techpool, which connects to `mcp.techpool.tech`. The second is a skill named `techpool`, spelled in lowercase. The names differ only in capitalization, but the roles are separate. The Techpool connector supplies the connection to Techpool, while the `techpool` skill is described as being for working in a company's Techpool account, which handles field service operations, through the Techpool MCP server.